**Five questions behind a deployment decision**

Is it okay to deploy this AI system? Answering that also means recording what the system does, how it arrives at its outputs, who is affected when it is wrong, and what oversight exists. An AI impact assessment that covers these points is a documented decision rather than a form to fill in, according to the `aia-generation` skill, which ships in the ai-governance-legal plugin of Anthropic's anthropics/claude-for-legal repository.